Priya leads a small team that is about to ship a Claude Code plugin connecting to several outside tools. She wants a review checklist so that nobody forgets a whole category of risk, but she is unsure how to divide it.

The plugin-dev toolkit in the anthropics/claude-plugins-official repository offers a structure. Its mcp-integration skill includes a server types reference for MCP (Model Context Protocol) servers, and that reference sorts security considerations into three areas: stdio security, network security and token management.

The first area concerns stdio servers, which Claude Code runs as local child processes, and covers command paths, user-provided commands, environment variables and file system access. Network security covers HTTPS or WSS, SSL certificates and token storage. Token management covers hardcoding, rotation, refresh and scopes. Priya gives her checklist those three headings.